**`/phone/extension/{extensionId}/inbound_blocked/rules` (Zoom Phone API)**

`/phone/extension/{extensionId}/inbound_blocked/rules` is the Zoom Phone API path for one extension's inbound block rules. GET lists the rules, POST adds a rule and DELETE deletes a rule. In the Phone reference of the partner-built Zoom plugin for Claude, the add and delete operation IDs are spelled "Extensiont", with an extra "t", while the list ID is spelled "Extension".

```
GET    ListExtensionLevelInboundBlockRules
POST   AddExtensiontLevelInboundBlockRules
DELETE DeleteExtensiontLevelInboundBlockRules
```